Before a SharePoint list or page is changed or published, the user is asked to confirm. That confirmation step is the default behavior described in the Claude changelog entry of Dec 10, 2026. It applies in organizations that route Claude Desktop through their own inference provider, a setup named Claude Desktop on third-party (3P), and it belongs to the built-in Microsoft 365 connector there.